**I assumed the presync export in the TRES Finance ERP rule skill hands back the spreadsheet straight away. Is that right?**

No. The export query only triggers the presync report, which shows how current ERP rules map transactions to accounts. The `tres-erp-rule-suggestions` skill then has Claude poll the GraphQL `report` query every 5 seconds, for at most 60 attempts:

```graphql
query {
  report(name_Icontains: "<exportName>", limit: 1, ordering: "-createdAt") {
    results { id status progress link }
  }
}
```

Here `name_Icontains` holds the export name given when the export was triggered. Once `status` reads `DONE`, Claude uses `curl` to download the file from the `link` URL and saves it as `data/<org_name>/presync.xlsx`.